A trade journalist covering Korean enterprise IT wants to know how clients respond when a decades-old system finally gets rebuilt with AI help. She expects to hear praise for shorter timelines.

Hyosup Bae, Director and Head of Build Center at LG CNS, points to something else. In Anthropic's case study of the company's legacy modernization work with Claude Code, he said: "The most memorable customer reaction has been the realization that this is now possible."

The remark makes sense against the starting point. These systems are mission-critical, the engineers who understand them are scarce, and the documentation is thin. Bae had explained that customers see modernization as clearly necessary, but that cost, timeline and quality risks make it difficult to initiate. The Build Center he leads is LG CNS's 200-engineer technology delivery organization, and it adopted Claude Code as its standard development approach.